**Editing a live app without triggering a review**

A developer edits a live Linked billing app and sees no confirmation prompt, no request to prove a domain, and no review by Anthropic. In the Claude Platform OAuth beta, that is the behavior under invoiced billing, where the developer's organization is invoiced for API usage and purchases no prepaid credits. The edit is stored at one of two moments: when a logo is uploaded or removed, or on a click of **Save changes**.